# The Claude Academy course "Building with the Claude API"

"Building with the Claude API" is a course on Claude Academy, at academy.claude.com. Its sections run in this order:

1. Accessing Claude with the API
2. Prompt evaluation
3. Prompt engineering techniques
4. Tool use with Claude
5. RAG and Agentic Search, where RAG stands for Retrieval Augmented Generation
6. Features of Claude
7. Model Context Protocol (MCP)
8. Anthropic apps - Claude Code and computer use
9. Agents and workflows
10. Final assessment

The opening section covers the basics of calling Claude. Its lessons are Accessing the API, Getting an API key, Making a request, Multi-Turn conversations, System prompts, Temperature, Response streaming and Structured data. A quiz on accessing Claude with the API closes it.

The last teaching section, Agents and workflows, begins with a lesson of the same name. Three lessons on workflow types follow: parallelization, chaining and routing. After them come Agents and tools, Environment inspection, and Workflows vs agents. The section ends with the Quiz on Agents and Workflows, which is marked as 5 minutes long and numbered quiz 7 of 8.

The course has eight quizzes in total. The eighth is the Final Assessment, which comes directly after the Quiz on Agents and Workflows. A completion badge is listed at the very end of the course outline.